A contractor building a video-coaching site wants uploaded lesson recordings turned into text. Browsing the partner-built Zoom plugin for Claude in Anthropic's knowledge-work-plugins GitHub repository, she finds a folder that seems to fit and wonders whether she is supposed to run it herself.

The folder holds `scribe`, a background reference skill for Zoom AI Services Scribe, Zoom's service for transcribing media files. Its frontmatter marks it as something a user does not invoke:

```yaml
name: scribe
user-invocable: false
```

The description says to use it "after routing to a transcription workflow." It then applies when the work involves uploaded or stored media, Build-platform JWT (JSON Web Token) auth, fast mode transcription, batch jobs, or transcript pipeline design. Her uploaded lesson recordings fall under the first of those cases.